**Q: We already route access requests through a ticketing system. Am I right that Claude Code spend cap increases on Google Cloud can be automated the same way?**

Yes, if you run the Claude apps gateway, the self-hosted service that sits in your Google Cloud project between Claude Code and Claude on Google Cloud. The gateway serves an admin API for spend limits, so you can set and change caps programmatically, and that includes scripting cap increases. A ticketing workflow is the example that Anthropic's October 27, 2026 article on Claude Code costs gives. Information can flow the other way too: the gateway Admin API can feed spend-limit status straight into your ticketing system.